**Q: Short version, please. What is supposed to happen to each subagent in the single-agent-loop-kit support-desk example?**

The answer key for that example, in the GitHub repository anthropics/single-agent-loop-kit, offers what it calls a reasonable worklist for the six subagents behind the router:

1. Merge `orders` and `shipping`.
2. Fold `returns`.
3. Fold `account`.
4. Call `diagnostics` as a tool.
5. Leave `claims`.

Those steps line up with the four verdicts that the key uses. The pair `orders` and `shipping` is marked `merge` (then fold), both `returns` and `account` are marked `fold`, `diagnostics` is marked `as-tool`, and `claims` is marked `keep`. The key is meant to be read after you have run the audit, as a check on the result.